An organism that people can grow, cultivate and evolve through feedback, selection and adaptation: that is what software starts to feel like when it is built with the discipline of Datadog's Temper kernel, according to Datadog's Sesh Nalla. He tied a further possibility to a condition. Should agents be able to build software autonomously inside factories that have this discipline, teams maybe need not stop at dark factories, the processes in which agents work on without humans on the virtual factory floor.